`anthropic_beta_claude_tag_slack_channel` is the Terraform resource that manages a Slack channel's setup, settings, and removal in Claude Tag. Destroying it does more than end Terraform's management: it removes the channel from Claude Tag, and the channel's sessions and memory go with it. The removal can't be undone. The resource uses the Claude Tag API, which is in beta and available to Claude Enterprise organizations only.